**`RawMessageStreamEvent`**

`RawMessageStreamEvent` is the type of the events that make up a streaming response from the Claude Messages API (`POST /v1/messages`). It is a union of six objects, each identified by its `type` value:

- `RawMessageStartEvent`: `message_start`
- `RawMessageDeltaEvent`: `message_delta`
- `RawMessageStopEvent`: `message_stop`
- `RawContentBlockStartEvent`: `content_block_start`
- `RawContentBlockDeltaEvent`: `content_block_delta`
- `RawContentBlockStopEvent`: `content_block_stop`

Three of them concern the message as a whole and three concern an individual content block.